**Am I right that Anthropic quoted a statistic about nearly nine in ten executives raising AI spending, but still said money isn't the whole problem for retailers?**

Yes. In the article announcing its Enterprise AI Transformation Guide for Retail, Anthropic cited PwC as reporting that 88% of executives planned to increase AI investment that year. The figure is PwC's, not Anthropic's own. Anthropic then argued that "investment alone isn't the bottleneck" and pointed to other difficulties for retailers: fragmented technology stacks, seasonal demand cycles that complicate return-on-investment modeling, and the scarcity of teams that know both retail operations and AI.